Under "What's included", the Claude marketplace listing for "OG for Google Ads: Manage, Audit & Report" names `google-ads`, described as "Google Ads with Opus Growth". It covers six campaign types: Search, Performance Max, Shopping, Demand Gen, Display and App. The description of `google-ads` also lists keywords, negatives, search terms, ads and extensions, bidding, audiences and conversion tracking.